Which misclassification theory is a proposed working arrangement most likely to fail on, and does a prior audit or settlement bear on it? Those two points fill the "What could go wrong" item of a brief that a non-lawyer takes to an attorney before a final classification call. The prior-audit or settlement overlay appears only if any exists. Anthropic's claude-for-legal GitHub repository specifies this brief in the `worker-classification` skill of its employment-legal plugin.